**Worked example: one case through a crash and a restart**

A developer evaluates a Claude-powered summarizer with an eval runner, the script that runs the app over test cases and grades each output. Results are keyed by (case, rep), meaning one repetition of one case. Follow case A, rep 0.

**First run, rate limiting.** The request meets a 429. The runner backs off with jitter and tries again, up to its attempt cap, and every try is rejected. It writes the failure to `errors.jsonl`, the errors sidecar, along with the retry count, so the gap between attempts run and attempts scored shows in the data. Retrying with no delay would have multiplied cost invisibly and could have turned a transient 429 into a torn-down batch. The process later crashes.

**Second run, hung stream.** Resume is idempotent at (case, rep), so the runner skips exactly the rows already in `results.jsonl` and picks up case A again. This time the stream hangs while sending keepalives, which would fool an inactivity timer indefinitely. The hard per-case wall-clock ceiling fires, and the attempt is logged as a timeout rather than a zero. The slot is free and retries stop, but the request itself cannot be aborted and may still be running in the background.

**Third run, success.** Case A completes, and one row lands in `results.jsonl` with its score and transcript from the same call. No duplicate row exists for that rep.

**Final state.** The sidecar is append-only across resumes, so it still holds two lines for case A, one per failed attempt. The successful row supersedes both.